**Code review: a Python spend report for Claude Enterprise**

A teammate submitted this Python SDK script, meant to show a twenty-member sample of effective spend limits (the limit that applies to each member) from the Spend Limits API:

```python
import anthropic

client = anthropic.Anthropic()
rows = client.beta.organization.spend_limits.effective.list(limit=20)

for row in rows:
    if row.scope.type != "user":
        raise ValueError("unexpected scope")
    print(row.scope.user_id, row.period_to_date_spend, row.amount)
```

**Sample size.** The loop prints everyone. The underlying endpoint, `GET /v1/organizations/spend_limits/effective`, covers all current members, and the SDK keeps fetching pages during iteration. `limit` is only the page size. To stop at twenty, count rows and break.

**The exception.** Scope types are an open set, so an unfamiliar value should be skipped and should not crash the report. The same holds for any later branch on the row's `source`, which names the level that the limit resolved from: `user` for a per-user override, `seat_tier`, `rbac_group` or `organization`.

**Missing amounts.** On an effective row a null `amount` means unlimited, and printing `None` hides that from readers.

The revised version lists every member, with the Enterprise Admin API key read from `ANTHROPIC_API_KEY`:

```python
import anthropic

client = anthropic.Anthropic()

for effective_limit in client.beta.organization.spend_limits.effective.list(limit=20):
    scope = effective_limit.scope
    if scope.type == "user":
        amount = effective_limit.amount or "unlimited"
        print(scope.user_id, effective_limit.period_to_date_spend, amount)
```

**A requested addition.** The author proposed a "group budget remaining" column for members whose `source` is `rbac_group`. That figure has no meaning here. A group limit is a per-member default, and each inheriting member is measured against their own spend alone.